**The weekly allowance in Claude Code**

The weekly allowance on a subscription plan is drawn down at the same time as the session allowance: Claude Code usage counts against both at once. As a result, one burst of heavy activity, such as a large workflow fanout, can exhaust the weekly allowance before the session window has reset. Claude Code then shows a message like `You've hit your weekly limit · resets Mon 12:00am`.